**Base URL variables for LLM gateways in Claude Code**

`ANTHROPIC_BASE_URL` and four related environment variables configure Claude Code to use an LLM gateway, the service that handles authentication and routing between Claude Code and the cloud provider. The full set is:

- `ANTHROPIC_BASE_URL`
- `ANTHROPIC_BEDROCK_BASE_URL`
- `ANTHROPIC_AWS_BASE_URL`
- `ANTHROPIC_VERTEX_BASE_URL`
- `ANTHROPIC_FOUNDRY_BASE_URL`

After setting one, run `/status` in Claude Code to confirm which base URL the session is using.